**Troubleshooting: shortcuts behave differently in Claude Code's agent view**

Agent view is the screen opened with `claude agents`. Its shortcuts come from the `Agents` keybinding context, which requires Claude Code v2.1.257 or later.

*Ctrl+S regroups the sessions and does not stash my text.*
This is expected. While agent view is open, Claude Code uses the `Agents` binding for any key that context binds and ignores a `Chat` or `Global` binding on the same key. Ctrl+S is the default for `agents:switchView`, which switches session grouping between state and directory, so the default `chat:stash` is not triggered.

*My custom `Global` binding on Ctrl+T does nothing there.*
The same precedence rule is the cause. In agent view, Ctrl+T runs `agents:togglePin`, which pins or unpins the selected session.

*Ctrl+F, Ctrl+R or Ctrl+Up does not find, rename or jump.*
Check the version. Four actions need v2.1.288 or later: `agents:find` (Ctrl+F) finds sessions by name with the `n:` filter, `agents:rename` (Ctrl+R) renames the selected session, and `agents:previousGroup` (Ctrl+Up, Meta+Up) and `agents:nextGroup` (Ctrl+Down, Meta+Down) jump between group headers.

*Ctrl+X Ctrl+E does not open my editor from the dispatch input.*
Agent view fires bindings on single keystrokes, so this two-step chord has no effect there even though it is bound to `chat:externalEditor`. Press Ctrl+G, the default single keystroke for that action.

*I cannot find an `agents:` action for the external editor.*
None exists. The dispatch input follows the `Chat` context's `chat:externalEditor` binding, so changes go in a `Chat` block of `~/.claude/keybindings.json`:

```json
{
  "bindings": [
    {
      "context": "Chat",
      "bindings": {
        "ctrl+e": "chat:externalEditor"
      }
    }
  ]
}
```